**Q: People keep mentioning "skill chaining" with the Zoom plugin. Could you show me what that looks like when someone asks the chat bot to schedule something?**

Skill chaining means several of the plugin's skills each handle part of one request. The Team Chat bot use case in the Zoom plugin of Anthropic's knowledge-work-plugins repository illustrates it with this command:

```
/bot schedule a team standup tomorrow at 10am for 30 minutes
```

The flow has four steps:

1. **zoom-team-chat** receives the command via webhook.
2. The large language model (LLM) parses a "create_meeting" intent.
3. **zoom-rest-api** creates the meeting.
4. **zoom-team-chat** sends a confirmation with buttons.

Two skills take part, with zoom-team-chat at both ends of the exchange and zoom-rest-api performing the action in the middle.